**I have two IDs from a Claude Tag attachment, one starting `btgt_` and one starting `capp_`. Which goes where in Python?**

The `btgt_` value identifies the Bundle target, the record of one Bundle attached to one Slack channel or workspace, and it's the positional argument. The `capp_` value identifies the Bundle and goes in the `bundle_id` keyword. With the Python SDK:

```python
import anthropic

client = anthropic.Anthropic()

target = client.beta.organization.claude_tag.bundles.targets.retrieve(
    "btgt_011CZkZpBv9yQd6wKhAr8MnU1CZkZwPd5fSj8tMxUr3ZcH",
    bundle_id="capp_011CZkZjLP1cWxj5EtMmdgbq",
)

print(target.type)
```

This call reads that one target and prints its type. Both IDs are required, since a target doesn't hold its Bundle's ID. The method sits under `client.beta`, and the Claude Tag API is a beta that only Claude Enterprise organizations can use.